# Decision guide: setup token or your own certificates for a Claude Enterprise MCP tunnel

Before deploying the tunnel stack for an MCP tunnel in Claude Enterprise, pick one of three certificate options: a setup token, your own certificate authority (CA), or your own server certificate. Four questions settle the choice.

1. **Can the deployment be given both a setup token and access to `api.anthropic.com`?** If either is ruled out, use your own certificates.
2. **Must the CA key stay out of the deployment?** If so, you need your own server certificate. Bringing only your own CA doesn't achieve this, because under that option the key is in the deployment, just as it is with a setup token.
3. **Will you deploy with `kubectl apply` or Kustomize?** Either tool requires your own server certificate.
4. **Should several clusters share one CA?** A setup token doesn't allow sharing, so use your own certificates.

The answers map to options as follows:

| Situation | Option |
| --- | --- |
| No setup token or no `api.anthropic.com` access | Your own certificates |
| One CA across several clusters | Your own certificates |
| CA key kept out of the deployment | Your own server certificate |
| `kubectl apply` or Kustomize | Your own server certificate |
| None of the above | Setup token |

"Your own certificates" means that you create the CA and may also create the server certificate for the stack's proxy. Questions 2 and 3 make that second step mandatory. When several rows apply and one of them names your own server certificate, choose that option, since it also has you create the CA. When no row in the first four applies, the setup token is the option to use.